**Q: Big picture, what ideas do I need before I can read a Claude Code plugin's folder?**

Anthropic's plugin-structure skill, in the plugin-dev plugin, says that Claude Code plugins follow a standardized directory structure with automatic component discovery. It names five key concepts. The first is a conventional directory layout, which allows automatic discovery. The second is manifest-driven configuration, where the manifest is the file `.claude-plugin/plugin.json`. The third is component-based organization into commands, agents, skills and hooks. The fourth is portable path references using `${CLAUDE_PLUGIN_ROOT}`, an environment variable for paths inside the plugin. The fifth is the distinction between explicit and auto-discovered component loading.